A creative operations lead chairs a long weekly meeting to go through design requests, and many of them bounce back because someone forgot a file or a link.

Cyera's marketing team had the same routine, as told in Anthropic's case study on its Claude Enterprise rollout. Asana tickets and requests were reviewed in a weekly meeting that ran an hour or more, and they went back and forth when a Figma file or a URL was missing. Now every team member has an Asana agent. Gatekeeper agents catch the missing pieces before a ticket is submitted, and the marketer who runs the review has an agent that polls the others to keep everything current. "It saved her maybe 12 hours a week, which is insane," said Joe Tustin, Cyera's Principal Technologist for Applied AI.